A bootcamp graduate wants a TypeScript starting point for a local server with tools that only read files. The `build-mcpb` skill in Anthropic's mcp-server-dev plugin shows one for MCPB, a local MCP server packaged with its runtime. An excerpt:

```typescript
import { McpServer } from "@modelcontextprotocol/sdk/server/mcp.js";
import { StdioServerTransport } from "@modelcontextprotocol/sdk/server/stdio.js";
import { z } from "zod";
import { readFile } from "node:fs/promises";
import { join } from "node:path";
import { homedir } from "node:os";

const ROOT = (process.env.ROOT_DIR ?? join(homedir(), "Documents"));
const server = new McpServer({ name: "local-files", version: "0.1.0" });

server.registerTool(
  "read_file",
  {
    description: "Read a file's contents. Path is relative to the configured root.",
    inputSchema: { path: z.string() },
    annotations: { readOnlyHint: true },
  },
  async ({ path }) => {
    const text = await readFile(join(ROOT, path), "utf8");
    return { content: [{ type: "text", text }] };
  },
);

const transport = new StdioServerTransport();
await server.connect(transport);
```

`registerTool` takes a name, a config object and a handler. The input schema uses zod, `readOnlyHint: true` marks a read-only tool, and the last lines connect over stdio. The skill warns that MCPB has no sandbox, so path validation must be added.